**Q: I'm worried a real customer could stumble onto our half-built Linked billing integration and link their organization. Can they?**

Only if they are on the app's **Test users** list. Every new Linked billing OAuth app (Linked billing is in beta on the Claude API) starts in testing in the Claude Console. Until you publish the app and it is live, the people on that list are the only ones who can link it. The restriction also applies to your own team: a QA engineer who wants to try the linking flow before launch has to be on **Test users** as well.